**Q: How does the clinical-trial-protocol skill turn my device or drug name into an ID?**

The clinical-trial-protocol skill, in Anthropic's anthropics/healthcare GitHub repository, handles this in its initialization step (`references/00-initialize-intervention.md`). That step tells Claude to generate a file-safe identifier from the intervention name, meaning the name of the device or drug being studied. Three rules apply: convert the name to lowercase, replace spaces with hyphens, and remove special characters. The file gives two examples:

```
"Pembrolizumab" → "pembrolizumab"
"CardioSync Pacemaker" → "cardiosync-pacemaker"
```

A one-word drug name only loses its capital letter, while a two-word device name also gains a hyphen in place of the space. The identifier is used for file management and is stored as `intervention_id` in the skill's metadata file.